Amazon Bedrock and Google Cloud kept offering one Haiku model after February 19, 2026, even though calls to it on the Claude API started to fail with an error that day. A developer who saw those errors was advised to upgrade to Claude Haiku 4.5. The retired model with this platform exception was Claude Haiku 3.5, model ID `claude-3-5-haiku-20241022`.